Drafting a package description from memory, a contractor guesses at two field names: one for the main file and one for the oldest app version his local MCP server supports. He writes `entry` and `minHostVersion`.

Neither field exists in the v0.4 manifest for MCPB, which packages a local server with its runtime. The schema uses `additionalProperties: false`, so unknown keys like these are rejected. The entry point is `entry_point` inside the `server` block. The minimum host version is set with `compatibility.claude_desktop`, a semver range that blocks install if the host is older.

```json
"server": {
  "type": "node",
  "entry_point": "server/index.js",
  "mcp_config": {
    "command": "node",
    "args": ["${__dirname}/server/index.js"]
  }
},
"compatibility": {
  "claude_desktop": ">=1.0.0"
}
```